A run's thread, meaning the thread of a workflow run in Claude Managed Agents (beta), starts from the rules that govern a subagent's thread when async tools are in use. One rule of its own concerns stops. Any stop other than the budget fails the thread, ends its scripts and closes its open calls. Calls that wait on the developer get no exemption and are closed with the rest.